The PubMed connector for Claude handles several kinds of literature task. It can search for articles, retrieve their metadata and abstracts, and find related research. It can also access full-text content, but this ability comes with a condition: the full text is accessible only when it is available in PubMed Central (PMC), the full-text archive that the connector reaches alongside PubMed's biomedical citations.